**Q: I'm setting this up for our team and worry someone will type the wrong name. Am I right that Legal Builder Hub's uninstall won't remove skills from the core claude-for-legal plugins?**

That's right. The Legal Builder Hub `uninstall` skill declares the 12 core plugins that ship with claude-for-legal off-limits from the command. Its rule for Claude is never to uninstall a first-party plugin's skill, meaning a skill that belongs to one of those core plugins. The test is based on location: if the skill the user names resolves to a path inside one of the 12 plugins, Claude is told to refuse. The command exists for community skills that were installed through the hub.